"COBOL Modernization with AI: Breaking the Cost Barrier" is an article published by Anthropic about updating systems written in the legacy programming language COBOL. Its central argument concerns cost. Modernization of legacy code stalled for years, Anthropic says, because working out what the old code did was more expensive than rewriting it, and "AI flips that equation." The article goes on to claim that teams using AI can finish modernizing a COBOL codebase on a scale of quarters, where the work previously took years.